**The second half of a sandbox chart reinstall: what follows `helm install`**

A successful `helm install` marks the midpoint of reinstalling the sandbox chart for self-hosted Claude Managed Agents on GKE. The procedure has four steps. Step 1 edits the sandbox values file: drop `gke.sandboxAPIVersion` if present, align any `image.tag` or `image.references` with the server's release, and leave other `egress` and `gke` values alone because old policies aren't removed. Step 2 reinstalls the chart.

**Step 3: update owner references.** This loop, which is step 6 of the Agent Sandbox `v1beta1` move, keeps deleted sandboxes from leaving volumes and Secrets behind:

```bash
for object in $(kubectl -n cma get pvc,secrets,pods,services -o jsonpath='{range .items[?(@.metadata.ownerReferences[0].apiVersion=="agents.x-k8s.io/v1alpha1")]}{.kind}/{.metadata.name} {end}'); do
  kubectl -n cma patch "$object" --type=json -p '[{"op":"replace","path":"/metadata/ownerReferences/0/apiVersion","value":"agents.x-k8s.io/v1beta1"}]'
done
```

Should an admission policy refuse the Secret edits, take `secrets,` out of the first line. From then on, deleting a pre-move sandbox requires deleting the Secrets named with the prefix `<sandbox-name>-nonce`, or the session can't get a new sandbox.

**Step 4: delete leftover volumes.** Sandboxes deleted before step 3 leave their volumes. Set `kubectl -n cma get pvc` beside `kubectl -n cma get sandboxes`, and delete a `workspace-<sandbox-name>` volume only when its sandbox is missing from the second list. Deleting a volume permanently deletes its files.

**Then check the migration.** If an upgrade of self-hosted Managed Agents is also in progress, complete its "Start the new release" part first, including `helm upgrade` for any sandbox chart you didn't switch or reinstall. When a session can't run a command, read `kubectl -n cma logs deployment/cma-dispatcher`.